Moving a user profile registration from api.anthropic.com to AWS leaves the JSON payload and the `anthropic-version: 2026-10-21` header untouched. The path `/v1/user_profiles` also stays, while the host becomes one that includes the AWS region, and authentication switches to AWS SigV4 signing. The resulting address, `https://aws-external-anthropic.$AWS_REGION.api.aws/v1/user_profiles`, is where Claude Platform on AWS accepts POST requests for Create User Profile, a beta endpoint.